Claude Code-branded ASCII art is on the "not allowed" list in the branding guidelines for Claude Managed Agents (beta). The same entry covers visual elements that mimic Claude Code. The guidelines therefore govern how a partner's product looks as well as what it is named, and a compliant name such as "Claude Agent" does not lift the visual restriction.